**Q: We've tried a few agent tools, and I'm curious about context. If we used agents in Asana, would we have to brief them from scratch on what our team is working toward?**

Asana's Claude Marketplace listing says that agents arrive with context already in place. Everything in Asana runs on what the company calls the Asana Work Graph, and the stated result is that agents start with a team's goals, projects, and history. So by Asana's account, an agent such as one of its Claude-powered AI Teammates begins with those three kinds of information about the team that it works with.